While porting join code from a full-page Zoom integration to an embedded one, Olu copies the options object across. A reviewer asks him to check whether the meeting passcode field is spelled the same way in both versions.

It is not. In the Zoom Meeting SDK for Web, the parameter is `passWord`, with a capital W, in Client View, the full-page mode. In Component View, the mode that embeds in a custom element, it is `password`, all lowercase. The Component View skill in the partner-built Zoom plugin for Claude (anthropics/knowledge-work-plugins) lists this difference in its comparison of the two modes and flags it with a comment in its join example:

```javascript
await client.join({
  signature: signature,
  sdkKey: sdkKey,
  meetingNumber: meetingNumber,
  userName: userName,
  password: password,  // lowercase!
  userEmail: userEmail,
});
```

Olu renames `passWord` to `password`. The field is required only if the meeting has a password set.